The `400` error `cmek_not_ruled_out` concerns customer-managed encryption keys (CMEK) in the Claude Tag API, a beta for Claude Enterprise organizations only. It refuses a request that adds to a Bundle when the organization is approved for CMEK, or when its setup doesn't let Anthropic rule out such a key. That organization can still send requests that only remove. An organization actually using CMEK may also get this code on an add, or instead `400` `cmek_operation_unsupported` or `403` `compliance_configuration_restricted`.